A crossword publisher grades freelance clue submissions against a long house style guide, sent at the start of every Claude API request. Prompt caching already lets that repeated opening be stored once (a cache write) and reused at a lower price (a cache read). The editor assumes that moving the monthly grading to the slower, discounted queue would mean giving up those savings.

The discounts stack. Batch processing cuts 50% from every token in the request, and that includes cache writes and cache reads, so the developer keeps caching on and submits the grading requests as a batch. Results come back asynchronously within 24 hours. One warning belongs in the cost forecast: when requests run concurrently inside a batch, cache hits are best-effort rather than guaranteed. Some clue requests may miss the cached style guide, so the estimate should not assume that every request gets a hit.